**`ANTHROPIC_API_KEY` when the provider isn't `anthropic`**

`ANTHROPIC_API_KEY` authenticates a self-hosted Claude Managed Agents server to the Claude API while `inference.provider`, the setting that picks where model calls go, is `anthropic`. With `bedrock`, `vertex`, `foundry`, or `gateway`, no Claude API key is required, and the server disregards this variable along with `ANTHROPIC_AUTH_TOKEN` and `ANTHROPIC_BASE_URL`. There is a single exception: a model gateway whose key you direct the server to read from one of these variables.